**Late results alongside answers to tool calls**

A late result (delayed output for an async tool call on the Claude API) joins the `user` message that answers Claude's tool calls whenever Claude's last response made any. For a call to the `wait` tool, the two blocks share one message:

```json
{
  "role": "user",
  "content": [
    { "type": "tool_result", "tool_use_id": "toolu_02", "content": "A result arrived." },
    {
      "type": "tool_result",
      "tool_use_id": "toolu_01",
      "content": "227 passed, 1 failed: test_login"
    }
  ]
}
```

Here `toolu_02` is the wait call and `toolu_01` is the earlier async call. A response containing a server tool call or an MCP connector call with no result yet is a separate case with its own handling.